Who makes sure that the text Claude asks to swap out really sits in the file, and in only one spot? The developer's application does. It executes the Claude API's text editor tool, so before changing anything it looks for an exact match of the requested old text and verifies that the match is unique. If the count is anything other than one, it returns an error message in place of an edit. This duty comes with `str_replace`, the replacement command of `str_replace_based_edit_tool`.